Running Claude Desktop against Vertex AI was configurable with seven string MDM keys in the baseline set listed under v1.3036.0 on 2026-04-16. The GCP project and region go in `inferenceVertexProjectId` and `inferenceVertexRegion`, and the Vertex AI base URL goes in `inferenceVertexBaseUrl`. A path to a GCP credentials file belongs in `inferenceVertexCredentialsFile`. OAuth settings are split into a client ID (`inferenceVertexOAuthClientId`), a client secret (`inferenceVertexOAuthClientSecret`) and scopes (`inferenceVertexOAuthScopes`).